How big should the output cap be for a one-page answer? A developer at an energy-auditing firm estimated the length of a typical retrofit recommendation, added a little margin and used that number. Some recommendations now stop short.

The estimate left out the reasoning. In the Messages API, `max_tokens` is a hard limit on total output, which means thinking plus response text. A cap sized for the visible page gives the model little space to think first.

How much room is needed depends on effort, the `output_config.effort` setting for how many tokens the model spends. On Claude Fable 5, `max_tokens` should be large at `high` and `xhigh` effort. On Claude Fable 5.1, it should be large at `high` and above, which includes `max`. Since `high` is the default on both models, this applies to the auditing tool even if it never sets effort.